The part-time bookkeeper for a veterinary clinic lays a supplier's list of unpaid items next to the clinic's own records, and the two do not agree. He needs to know what each kind of difference probably means.

The ap-processor skill in Anthropic's small-business plugin reconciles a vendor statement's open items against the ledger and reads the differences in three ways:

- **On the statement, not in the books:** this is a bill the owner never received. The step is to ask the vendor for a copy.
- **In the books, not on the statement:** this item is often already paid and applied. The step is to confirm before chasing.
- **Amounts disagree:** a credit memo or a partial payment is usually the reason.

The last two readings are likelihoods, marked "often" and "usually." The skill also tells Claude never to create a bill from a statement line.